Consider a Slack workspace where Claude is off and a set of workspace instructions is stored. One support channel in it turns Claude on and stores instructions of its own. Claude is then on in that channel despite the workspace, and the channel's instructions are added to the workspace's, which stay in force. The two outcomes differ because Claude Tag, Claude's Slack teammate feature, gives each setting its own inheritance rule. The Claude Tag API (beta, Claude Enterprise only) exposes these settings as `enabled` and `instructions`.